**Our floor drawing is packed with machines, and honestly I'm worried Claude will skip one and none of us will spot it. How does setup cope with a crowded plan?**

For a busy drawing, the daily-production-report skill in Claude for Manufacturing gives Claude a fixed routine when setting up the floor view, its schematic of machine figures. Claude is told to state the machine count first, give one table per area, take approval one zone at a time past about 12 machines, and keep one floor per layout. The count comes first so that a missed machine gets noticed.

Density follows the skill's Dense floors rules, by confirmed machines drawn: Full mode up to 24, Compact for 25 to 60, and By area above 60. Those cutoffs are starting values.